**How to Use the Frontend Design Plugin with Claude**

This guide covers Frontend Design, a Claude marketplace plugin whose listing (claude.com/marketplace/plugins/frontend-design) calls it a frontend design skill for UI/UX (user interface and user experience) implementation. That listing recorded 1,134,112 installs.

**Step 1: Ask for an interface.** The skill activates automatically when you ask Claude to build a frontend interface. The listing offers three prompts to try:

- "Create a dashboard for a music streaming app"
- "Build a landing page for an AI security startup"
- "Design a settings panel with dark mode support"

**Step 2: Expect design decisions before code.** The plugin first sets up a design framework. It identifies what the interface is for, who its audience is, and which specific aesthetic direction to take. Directions given as examples include playful, luxury, retro-futuristic, maximalist and brutalist. Coding follows once that framework is established.

**Step 3: Review the result against the key design areas.** The listing names four areas that the plugin addresses, and each can serve as a question to put to the output:

- *Typography:* Is the type thoughtful, with unexpected font pairings?
- *Motion:* Is the movement orchestrated, and are there scroll-triggered interactions?
- *Spatial composition:* Does the layout use asymmetry and grid-breaking elements?
- *Visual depth:* Do gradients, textures and layered effects give the page depth?